A backend developer has stopped using his coding assistant. Each request left him staring at a loading indicator, and the answers often missed how his project fit together.

Those are the two fundamental challenges that Anthropic's case study says Windsurf addresses: speed and codebase understanding. Windsurf is an AI coding platform that uses Claude for its editor and for Cascade, its coding agent. On speed, the case study says that many AI assistants force developers to wait for responses, while Windsurf's infrastructure expertise enables instant interactions. Anshul Ramachandran of Windsurf put it this way: "Most AI systems make you wait around for results. We made ours fast enough to feel like a real-time collaboration with the developer." On the second challenge, the case study says this speed is combined with Windsurf's expertise in parsing enterprise-scale codebases.